Reviewers who want to see what a coding agent intends to do, and afterward read a thorough account of what it changed, may get both from a higher token-spending level. Fuller comments in the generated code and a larger number of tool calls might come along with it. On Claude models that support the setting, including Claude Sonnet 5.5 and Claude Sonnet 4.6, this level is called effort, and the Messages API takes it in `output_config.effort`.